**`createStreaming` in the Anthropic Java SDK**

The method `createStreaming`, reached through `client.messages()`, sends a Claude API request and streams the response. Its argument is a `MessageCreateParams` object describing the request. Its return value is a `StreamResponse<RawMessageStreamEvent>`, which the code opens in a try-with-resources block. Inside that block, `streamResponse.stream()` supplies the events one after another.

```java
try (StreamResponse<RawMessageStreamEvent> streamResponse = client.messages().createStreaming(params)) {
    streamResponse.stream()
        .flatMap(event -> event.contentBlockDelta().stream())
        .flatMap(deltaEvent -> deltaEvent.delta().text().stream())
        .forEach(textDelta -> System.out.print(textDelta.text()));
}
```

Here `client` is the SDK client and `params` is the request that was already built.